# Adopting an on-demand compaction block in the Claude API

On-demand compaction (beta `compact-2026-09-04`) lets an application ask the Claude API to summarize a conversation. The application sends a compaction request with `"compaction": {"type": "summarize"}` and receives one signed `compaction` block. The first request that uses the block in place of the summarized history is said to *adopt* it.

Adoption is a precise cut. The application removes from the front of the history exactly the messages that the compaction request carried, and puts the block first, as an `assistant` message of its own. The API also accepts the block as the first content block of the first kept message. Turns appended since the compaction request went out are the *kept turns*. They all stay, including their thinking blocks, and that thinking continues to verify.

None of the summarized messages should survive the cut. Re-sending them after the block can pass without an error, which makes the mistake easy to miss. The summary and the verbatim text then both reach the model. On a model with preserved thinking, where a replayed thinking block is checked against the conversation before it, the thinking inside those messages and after them becomes invalid.

The removed messages still matter to verification. Nothing before the block is transmitted, yet the kept turns are checked against the summarized messages as they stood at the moment the compaction request was sent. An application that keeps taking turns while the summary is being written must leave those messages unedited.

After adoption the block holds the first position on every later request, and each of those requests carries the beta header.